**WSL sessions in Claude Code Desktop**

A WSL session is a Code tab session in Claude Code Desktop on Windows that runs inside a WSL 2 (Windows Subsystem for Linux) distribution instead of on Windows itself. The session's Claude Code process, the tools it calls, and git all execute within that distribution. They use the distribution's Linux toolchain and native Linux paths, which is the same environment the project targets. Only WSL 2 works for this, since WSL 1 isn't supported.